Reaching an MCP server from the proxy of a Claude Enterprise MCP tunnel depends on a correct host and port in the route, working DNS, and firewall or network policy rules that let the traffic through. Test all of these from inside the proxy's pod or container. If the Helm chart's egress policy is enabled, confirm that `networkPolicy.egress.mcpServers` includes the server, remembering that a first entry ends the default rule for the release's namespace. These checks address `DNS lookup failed` and `upstream connection failed`.